**Wiping Claude Code settings and cached data on macOS, Linux, or WSL**

Session history, allowed tools, MCP server configurations, and every setting are lost when Claude Code's configuration files are deleted, so consider that before running these commands. For user settings and state on macOS, Linux, or WSL, run `rm -rf ~/.claude` followed by `rm ~/.claude.json`. Project-specific settings are handled separately: change into the project directory, then run `rm -rf .claude` and `rm -f .mcp.json`. Those four paths are the configuration files that Claude Code's cleanup steps remove.